**Handling the "bound to a different conversation" error in code**

The "bound to a different conversation" error is the Claude API's 400 for a thinking block that fails the prefix check, on models with preserved thinking such as `claude-opus-5-5`. To handle it:

1. Send the beta header `thinking-binding-controls-2026-08-01` and `prefix_mismatch_behavior: "error"` on every request, making a failure a 400 on every model.
2. On the error, switch only that conversation to `"drop_block"` for all later requests, and store the choice with it.
3. Send again once, and log the error.

A repeat of the same error means the setting didn't reach the API.